**Picking up yesterday's conversation**

Amara, a data analyst, closed her terminal in the middle of cleaning a spreadsheet pipeline with Claude Code. This morning she does not want to explain everything again.

Running `claude --continue`, or the short form `claude -c`, loads the most recent conversation in the current directory. The search includes finished background sessions, as well as sessions that added this directory with `/add-dir`.

Some sessions are skipped: those created with `claude -p`, those created with the Agent SDK, and those whose first prompt was `/loop`. This matters to Amara later in the week, when her last run came from a `claude -p` script and plain `claude -c` opens an older chat. To include the skipped kinds, she combines the flag with `-p` and a prompt:

```bash
claude -p --continue "query"
```